To see who used what and to remove one person's access individually, an organization running Claude Code behind an LLM gateway needs credentials that map to people. The administrator gets this by creating a key at the gateway for every developer, called the developer key. How many keys to issue depends on the sign-in plan. Rollouts in which developers sign in with company accounts skip the per-person keys, and one key for testing the gateway is what the administrator issues.